An engineer at a freight company is writing error handling for a tool that adds Claude to dispatch channels in Slack. Her first version searches the message text to guess what went wrong.

The Claude Tag API (beta, Claude Enterprise organizations only, header `anthropic-beta: experimental-claude-tag-2026-10-21`) gives her structured fields to use. A channel setup error, returned when the channel was set up but its settings were not applied, has this shape:

```json
{
  "type": "error",
  "error": {
    "type": "invalid_request_error",
    "message": "settings.model: must be a model the organization is offered",
    "details": {
      "error_code": "slack_channel_set_up_settings_refused",
      "slack_channel_id": "slch_011CZkZmRt4vNq8sHbYw2KdX"
    }
  },
  "request_id": "req_018EeWyXxfu5pfWkrYcMdjWG"
}
```

She can branch on `error.details.error_code` and take the new channel's ID from `error.details.slack_channel_id`. The message adds the specifics, which here are that `settings.model` must be a model the organization is offered. For a code that isn't listed, she handles the failure by its HTTP status.